**Retention of earlier thinking blocks varies by model**

Retention of earlier thinking blocks, meaning which previously produced thinking blocks are kept, is a model-dependent behavior on the Claude API. A thinking block is a block that appears in a response when thinking is used. Each Claude model has its own answer as to which of the earlier ones it keeps. Any statement about retention is therefore incomplete until it identifies the model that it describes.